`phone:update:inbound_blocked_for_all` is the Zoom Phone granular OAuth scope tied to the endpoint "Mark a phone number as blocked for all extensions", one of the Inbound Blocked List APIs. Its action is `update`, and it is listed in two suffixed variants:

```
phone:update:inbound_blocked_for_all:admin
phone:update:inbound_blocked_for_all:master
```

The mapping is recorded in `skills/oauth/references/granular-scopes.md`, which belongs to the partner-built Zoom plugin in the anthropics/knowledge-work-plugins repository.